**A monitoring alert fires at 1,012 threads**

An alert that treats more than 1,000 threads in one workflow run as impossible could fire falsely on Claude Managed Agents (beta). A workflow, the program an agent writes to run other agents, that started close to its maximum may have had some agents fail, and the server can give each failed agent another attempt on a new thread. The cap of 1,000 covers agents started. Nor would the session's child-thread limit have stopped the count, since it excludes threads that belong to a run.